Traffic classes are the separate workloads inside a project's Claude API usage, for example an interactive path and a nightly job. Sharing one API key does not merge them. In the `/claude-api cost-optimize` workflow they are noted while the scope is being set, and three later activities are then carried out once per class: profiling the cost, ranking the levers, and validating each change. The reason is that a "cost per task" figure blended across classes has no meaning.